**Q: I thought Claude for Outlook was capped at 25 emails unless I approved more. It clearly went through more than that and never asked. Is this a bug?**

That's expected behavior. The limit of 25 applies to each step, where a step is one piece of code Claude runs, and one request can involve several. In any step, Claude for Outlook may list as many as 25 emails from your folders without approval, for instance the newest messages in a folder or messages from one sender. It may also open emails it has already found. Added up over multiple steps, the total can pass 25 with no prompt.

Emails you select in Outlook and the conversation you have open are readable without approval as well, and they aren't counted against the 25.